**We already serve a customer through Claude, but they've never had a workspace linked to them. Now they're getting their own EFS bucket. What happens with their existing traffic?**

You move it. On Claude Platform, when a customer has no linked workspace yet, create a new workspace with Enterprise Frontier Safeguards (EFS), link it to that customer, and shift any traffic they already have over to it.

In the Claude Console, follow **Create workspace** on the Workspaces page and select **Use this workspace exclusively for one of your customers** and **Enterprise Frontier Safeguards**, along with their bucket for both storage settings and any key. With the Admin API, `user_profile_id` makes the link. Customers who already have a linked workspace follow a separate procedure.